**Q: My Managed Agents session is already running and I forgot to give it a memory store. Which call adds one now?**

There isn't one. In Claude Managed Agents, a memory store (a beta feature: a collection of text documents that persists across sessions) can be attached only when the session is created. You list it in the `resources` array of the session creation request. Adding a store to a running session is not supported, and neither is removing one. File resources differ here, because the creation-only restriction doesn't apply to them. Since your current session can't gain the store, create a new session that includes a `memory_store` entry in `resources`, and decide up front which stores each session needs.